**Getting a mod's prompt in early, or counted as the user's**

A Claude Code mod, the extension code of a plugin, may not want its prompt held until the current turn finishes. Giving `wait: false` to `$.prompt.submit` places the prompt into the running turn at the next step. Separately, a prompt that responds to something the person pressed, typed as a command or answered can count as a turn that person started, through `consent` on the same call and `next.origin.isByPerson`. All three date from version 2.1.333, November 30, 2026.